PR Steward, the Claude Code agent that pushes fixes to GitHub pull requests you open, chooses its own approach by default. It picks one itself and doesn't ask you which to take. This is one of its default instructions, which apply when you give it none of your own and describe what PR Steward aims to do.